Access that does not work, combined with nobody knowing what the new person should be doing, is almost always what ruins a first day, and a bad first day is the most common reason a hire does not stick. The problem is described as entirely preventable, and the response is a day-one schedule with specific times, such as a 7:00 welcome with paperwork and a 9:00 ride-along. These are claims made by the onboarding reference of the hiring-screener skill in Anthropic's Small Business plugin.